Approval fails for a Connector Request, meaning members' request for a directory connector, when it was previously denied and has no member waiting. To get the connector enabled, an organization can turn it on in claude.ai's settings. Alternatively, it can remove any Connector Request Block, wait until a member asks again, and then approve. In the Claude platform's beta Connector Requests API, this case produces HTTP 400 with `details` of type `BetaConnectorRequestDeniedErrorDetails` and the error code `connector_request_denied`.